Amazon Bedrock and Claude Models on Google Cloud (Google managed) report exhausted schema compile time with a 529 error. The case arises when an organization has used up its share of time for compiling JSON output schemas in Claude structured outputs. Outside those two platforms, the same condition produces a 429 `rate_limit_error` whose error code is `schema_compilation_rate_limit_exceeded`.